A developer runs a study-help app for chemistry students on the Claude API with the Anthropic PHP SDK. Every so often a question comes back declined, and the support dashboard records only "no answer". She wants the log to say what kind of problem the request ran into and why.

The response already carries that information. When a message's `stopReason`, the field that says why generation ended, is `'refusal'`, the response includes a structured object called `stopDetails`. Its `category` property classifies the refusal, and its `explanation` property describes it. She can log both directly.

```php
if ($message->stopReason === 'refusal' && $message->stopDetails !== null) {
    $logLine = $message->stopDetails->category . ' | ' . $message->stopDetails->explanation;
}
```

Because the two values are separate properties, the dashboard can group declined requests by `category` and show `explanation` in the detail view.